**Finding where the tokens go**

Token consumption in Gareth's engineering department jumped last month. He polled his team leads about what changed and got guesses: a new plugin, a heavier model, one very busy team.

Claude Code's OpenTelemetry metric `claude_code.token.usage` lets him test each guess. Claude Code exports it as time series data once telemetry and a metrics exporter are on:

```bash
export CLAUDE_CODE_ENABLE_TELEMETRY=1
export OTEL_METRICS_EXPORTER=otlp
```

For usage monitoring, the metric can be broken down by token `type`, user, team, model, `skill.name`, `plugin.name` or `agent.name`. Gareth groups it by `plugin.name` to check the plugin theory, by model to check the second guess, and by team or user to check the third. Grouping by `skill.name` or `agent.name` shows whether a particular skill or agent accounts for the rise.